# The Mapbox Connector for Claude

The Mapbox connector is listed in the Claude marketplace at claude.com/marketplace/plugins/mapbox-mcp. Its job is to connect Claude to the location infrastructure that Mapbox runs. The tagline on the listing reads: "Location infrastructure for AI. Build maps, dashboards, and apps with live location data."

Mapbox presents itself as a provider of location infrastructure for AI. By its own account, it lets people build agents and apps that understand the physical world, and it names four ingredients: live maps, place search, routing, and current location data.

The way of working that the listing describes begins with plain language. A user says what map, dashboard or location app they want, and Claude builds it with live Mapbox data. The range of tasks runs from finding addresses and planning driving routes to calculating travel times and reachability areas. A reachability area is the area that can be reached within a given travel time.

Where the answers come from is a separate point in the listing, made under the heading "Location answers you can trust." According to the listing, addresses, places, coordinates and distances are drawn from live Mapbox data instead of the model's memory. This claim fits the rest of the description: the word "live" appears in the tagline, in Mapbox's account of its maps, and in the explanation of what Claude builds with.